**Inspecting servers from a file you didn't write**

Suppose a coworker sends you their MCP (Model Context Protocol) server config, or you want to try the servers listed in a client application's config or in a file committed to a repository. The MCP Inspector should read that file and leave it exactly as it was. A catalog (`--catalog`) is writable and meant for your own servers, so it gives no such assurance. The flag that guarantees the file stays untouched is `--config`.